Volunteers at a wildlife charity keep a shared spreadsheet of the bulk thank-you-letter jobs that their Java tool has submitted, pasting in each ID by hand. Rows go missing, and the new maintainer wants a startup report built from what the platform itself knows.

Those jobs are Message Batches, groups of Messages API requests processed asynchronously, and the Claude Java SDK can enumerate them. `client.messages().batches().list()` lists the batches, and chaining `.autoPager()` gives something that `forEach` can loop over, one batch per pass:

```java
client.messages().batches().list().autoPager().forEach(b -> System.out.println(b.id()));
```

Each `b` exposes fields such as `b.id()`. An ID found this way can be passed to `client.messages().batches().retrieve(...)` to check on a job, or to `resultsStreaming(...)` to read its letters. Results stay available for 29 days after a batch's creation, so the report is most useful for jobs inside that window.